**Q: Terse one: what does "programmatic tool calling" change, and where does the code run?**

It changes who issues the individual calls. Ordinarily each tool call costs one model round trip: Claude asks for a call, the result comes back, and Claude is invoked again. With programmatic tool calling on Claude Platform, Claude calls your tools from code, so that round trip per call goes away.

The code runs in the code execution container. As an example, checking the shipping status of 50 orders could be a loop in that container that invokes your status tool for each order, in place of 50 separate passes through the model.